**Will Claude still remember you after the move?**

A backend developer, Anil, has spent months letting Claude learn his projects and has tuned Claude Code to his habits. Before moving his personal account into his employer's organization, he is drafting a long note to re-teach everything.

Much of that may be unnecessary. In a migration to a Team or Enterprise organization, Claude's memory from chats and projects moves, unless the organization has memory turned off. Even with memory on, the organization's settings may stop some of it from moving.

Claude Code memory and personal settings follow a separate rule. These settings include tool settings, notification preferences, and consents. They move unless his organization account already has its own values set. Anil can check the last screen before confirming, which lists what will and won't move from his account.